**Showing live text when the model may change partway**

Consider a chat interface on the Claude API that displays words as they arrive and also needs a second model to step in after a refusal. Neither goal has to be dropped. The interface can keep rendering incoming text, flag the spot at which a different model picks up, and identify the model responsible for the answer. The Claude Platform combination behind this is streaming a response with server-side fallback.